To confirm that nobody has altered the record of Anthropic personnel's access to its content, an organization can run the verification itself. It checks two kinds of proof, inclusion and consistency, on infrastructure that it controls. The proofs belong to a signed record of Access Transparency events that can only be appended to. This record is the organization's transparency log, which is in beta.